Before cleaning up after each agent run, Tomás copies the whole event log and the agent's settings into a folder on his laptop. He worries that once he shuts a run down, he won't be able to see what the agent did when a teammate asks about last week's fix.

With Claude Managed Agents, archiving already preserves this. Archiving is the call that marks a session (one run), an environment (a container template) or an agent (a reusable config) as finished. It does not remove the resource. The record, the configuration and the event history are kept for audit, and anyone can retrieve the resource later by its ID.

What changes is visibility: an archived resource is hidden from default list views. Tomás can keep the session ID and close the run in the Python SDK:

```python
client.beta.sessions.archive(session.id)
```